**A failing state report stops the run**

Raising an exception inside `_browser_state` (TypeScript: `browserState`), the driver's state report, ends a browser toolset run, and using `ToolError` there doesn't change the outcome. The SDK raises the same error type for this as it does for a configuration mistake, a misuse of the SDK during a call, or a call after `close`. Your application has to deal with it, because it passes uncaught through the tool runner and through `tool_result` (TypeScript: `toolResult`). In the beta Python and TypeScript toolset, that error is `ToolsetUsageError`.